Most request fields cannot be customized per backup model when the Claude API retries a refusal through server-side fallback (beta). Setting one on an entry returns the 400 error `fallbacks.{index}: '{field}' is not a supported field`, and the fix is to delete it there. The exceptions are `speed`, `thinking`, `output_config`, `max_tokens` and `model`. Even `thinking` has a limit: `between_tools` is valid as a type on the request's top-level `thinking` but not inside a `fallbacks` entry, which needs some other type.